# The identity of a vault credential in Claude Managed Agents

Every credential in a Claude Managed Agents (beta) vault has a field that identifies it, called its key. An MCP credential, which authenticates to an MCP server, is keyed by `mcp_server_url`. An environment-variable credential is keyed by `secret_name`, as in this example:

```json
{
  "display_name": "Notion API key for sandbox",
  "auth": {
    "type": "environment_variable",
    "secret_name": "NOTION_API_KEY",
    "secret_value": "ntn_your-secret-here",
    "networking": {
      "type": "limited",
      "allowed_hosts": ["api.notion.com"]
    },
    "injection_location": { "header": true, "body": false }
  }
}
```

The key must be unique among the active credentials of a vault. Submitting a second credential named `NOTION_API_KEY` to a vault that already has an active one returns a 409, and the same holds for a repeated `mcp_server_url`.

Fields then fall into two groups:

| Can be updated | Immutable |
|---|---|
| Secret values | `mcp_server_url` |
| `display_name` | `secret_name` |
| `injection_location` (environment-variable credentials only) | `token_endpoint` |
| | `client_id` |

Rotating the secret above, relabeling it, or changing where in the request it is injected are all updates. Changing anything in the right-hand column takes two steps: archive the credential, then create a new one. Archiving purges the secret and frees the key, which is why uniqueness counts only active credentials. The order matters when the replacement keeps the same key. Changing the `client_id` of an MCP credential while keeping its `mcp_server_url`, for instance, requires archiving first, since creating the new credential beside the active one would be a duplicate.

One more constraint bounds the vault as a whole: it holds a maximum of 20 credentials, whatever their types.